**The `userConfig` manifest key in a Claude Code plugin**

`userConfig` is a key in a Claude Code plugin's manifest, the file `.claude-plugin/plugin.json`. It declares the values that the plugin needs from the person using it, such as the address of a team API. Claude Code shows each declared option in a configuration dialog, where the option's `title` is the label and its `description` appears beneath it. Users therefore don't edit `settings.json` themselves.

```json
{
  "name": "my-plugin",
  "userConfig": {
    "api_url": {
      "type": "string",
      "title": "API URL",
      "required": true,
      "description": "Base URL of your team's API"
    }
  }
}
```